An auto parts distributor reaches Claude through Microsoft Foundry. Its developer wants a catalogue assistant whose fitment answers link to the product sheet behind them, and she is unsure which API to build on. A sister company on Amazon Bedrock may reuse the design.

She should send product sheet excerpts as `search_result` blocks, which give Claude text with a source and title to cite, and use the Messages API. On Microsoft Foundry, Amazon Bedrock, Amazon Bedrock (bedrock-runtime) and Claude Models on Google Cloud (Google managed), that API supports search results for all models. Managed Agents isn't listed for search results on those four platforms.

The blocks can travel in a user message or inside a tool result. Citations are off by default, so each block needs `"citations": { "enabled": true }`, and all search results in a request must share the same setting.